To list which requests a safety classifier declined in an ended Claude Message Batch, check two conditions on every result entry. The type must be `"succeeded"`, since refusals are reported under that type, and the message's stop reason must be `"refusal"`. With the Python SDK, where `client` is `anthropic.Anthropic()` and `batch_id` identifies the ended batch, the entries come from `client.messages.batches.results`:

```python
refused = [
    entry
    for entry in client.messages.batches.results(batch_id)
    if entry.result.type == "succeeded"
    and entry.result.message.stop_reason == "refusal"
]
```